**Q: AI Lawyer plugin for Claude: what address does it connect to?**

It connects to mcp.ailawyer.pro. The AI Lawyer plugin on the Claude marketplace includes a connector, the component that makes this connection, and the connector has the same name as the plugin: AI Lawyer. Under the "What's included" heading, the marketplace listing shows that connector with the note "Connects to mcp.ailawyer.pro". The connector appears there separately from the plugin's five skills, which are case-organization, contract-review, document-drafting, get-started and legal-research. One of those skills, get-started, is intended for use after AI Lawyer has been connected.